**Is it safe to regex the text that Claude emits before a tool call? It seems to start with "I'll help you".**

No. That opening is one possible phrasing, not a convention. In Messages API responses under `tool_choice` `auto`, available on all Claude models, Claude might explain its actions with different wording and different approaches from one response to the next. A pattern built around a particular opening or layout can stop matching.

Handle the `text` block the same way you handle any other text from the assistant. For the call itself, read the `tool_use` block, which holds the call's `id`, the tool `name` and the `input` object as structured fields. System prompts and `<examples>` can guide the commentary's style, but code shouldn't rely on its formatting.